**I'm curious whether our developers keep Claude Code's file changes or throw them away. Can that be tracked, ideally by kind of change?**

It can, through the tool usage metrics of the Claude Code Analytics API. These let you monitor acceptance and rejection rates for four Claude Code tools: Edit, MultiEdit, Write and NotebookEdit. The breakdown is by tool type, so you can compare, for instance, how often Write actions are rejected with how often Edit actions are. The data comes from the `/v1/organizations/usage_report/claude_code` endpoint as daily aggregates, one day per request, and the endpoint needs Admin API credentials such as a Console Admin API key.